**Is INC-2009 in the oncall-kit repo a real Anthropic outage?**

No. The file `test-fixtures/corpus/threads/INC-2009.md` in Anthropic's `anthropics/oncall-kit` GitHub repository is a made-up incident thread. Its own heading says so:

```
# INC-2009 — 2026-06-17 (FICTIONAL — test fixture)
```

The two people who post in it, Jordan Lee and Dan Kovac, are invented, and so are the date and the events, in which a trunk build skips its test suites and gets fixed with a revert. The On-Call Kit is a reference implementation for putting Claude in a team's incident channel, and this thread sits among its test fixtures. It shouldn't be cited as a record of anything that happened in Anthropic's continuous integration (CI) systems.